**Q: A teammate sent me the ZDR page on code.claude.com as "the rules for all Claude Code users." Is it that general?**

No. The page at code.claude.com/docs/en/zero-data-retention applies to Claude Enterprise organizations only. It describes ZDR for Claude Code on Claude Enterprise, one of two separate offerings through which Claude Code can get zero data retention (ZDR).

The other route is for Commercial organizations that run Claude Code with pay-as-you-go API keys. Their coverage comes from the organization's Legacy ZDR arrangement for the Claude API, and the code.claude.com page does not describe that arrangement. If your team uses such keys, consult the Claude API's data retention documentation instead, and confirm through your contract or Anthropic account representative that your organization holds Legacy ZDR.